On the screen of Mei's accounting helper, users see a raw list of objects where a sentence should appear. She has been printing `response.content` from the Claude API, which is a list of content blocks, and she wants only the words of Claude's answer.

The Claude Cookbook calculator recipe (April 3, 2024) extracts them in Python after the tool exchange has finished:

```python
final_response = next(
    (block.text for block in response.content if hasattr(block, "text")),
    None,
)
```

The expression walks through the blocks, picks the first one that has a `text` attribute and returns that text. If no block has text, the result is `None`. In one of the recipe's sample runs, the extracted value was "So the final result of evaluating the expression (12851 - 593) * 301 + 76 is 3689734." Mei can display `final_response` directly.